To connect a Zoom Team Chat bot to a large language model (LLM), the partner-built Zoom plugin's samples reference lists three examples: the general LLM integration pattern in zoom-chatbot-claude-sample, Cohere in zoom-cohere-chatbot-sample, and Cerebras in zoom-cerebras-chatbot-sample. For API integration with a database it points to unsplash-chatbot, for shortcuts and UI elements to zoom-team-chat-shortcut-sample, and for the Rivet SDK to rivet-javascript-sample. These six are the samples that the reference, kept in Anthropic's knowledge-work-plugins repository, rates Intermediate.